A plant with none of its systems connected can still get a make-to-order quote drafted from two things: an intake form and pasted cost figures. Each missing data source, whether ERP cost history, a planning export, a drawing or the plant's own template, has a defined fallback behavior of its own. This is how the quote-build skill is designed, one of the skills in Claude for Manufacturing, a reference-implementation plugin in the anthropics/claude-plugins-official repository that is not actively maintained.